"Where?" and "how long?" lead to different topics for an administrator of a Claude Console organization. How long Anthropic keeps data is a matter of data retention, which includes zero data retention. The place where inference runs, along with the place where data is stored, is set by data residency.